Checkmarx, Chainguard and Cyera are security products listed in the Claude Marketplace. By its listing, Checkmarx offers Claude-powered agents built for security and engineering teams to find, prioritize and fix vulnerabilities faster. Chainguard's listing says it secures the software supply chain as a source for open source, built for engineers and AI agents. Cyera's listing says it secures agents from the data layer up.